Couples using a wedding-planning app ask a Claude agent to shortlist venues. Each request needs its own run, progress has to appear in the browser as it happens, and the backend must respond whenever the agent calls the app's availability-lookup tool. The developer wonders whether a scheduled terminal script could handle this.

This work belongs in application code, written with an Anthropic SDK for the Claude API. Sessions and events form the data plane, the dynamic part that the product drives on every task or every turn. The backend calls `sessions.create()` once per request, reads the session's events with `events.stream()`, reacts to tool calls as they come in, and sends events with `events.send()`.

The agent and its environment are relatively static, so they are defined separately with the Anthropic CLI, `ant`. Both tools hit the same API; the split only concerns where each call lives.